**Console account, login succeeded, Claude Code gives a 403. Why?**

If the full message is `API Error: 403 Request not allowed` and it appears after you log in, check which role your Anthropic Console account holds. For Console users, the account should have either the "Claude Code" role or the "Developer" role.

Admins assign these roles on the Console's Members page at platform.claude.com/settings/members. If your account has neither role, ask an admin of your Console organization to give you one there.

A corporate proxy is another possible cause of this same 403, since proxies can interfere with API requests. If your role is already correct and you work behind a proxy, review your proxy setup next.